`agents/orchestration/deployment-orchestrator.md` is an example agent file inside `enterprise-devops`, the sample plugin that serves as the advanced example in the plugin-structure skill. That skill belongs to Anthropic's plugin-dev plugin in the claude-plugins-official GitHub repository. The file defines a specialized agent for orchestrating complex deployments across multiple environments. It shares the `agents/orchestration/` folder with `rollback-manager.md`, and the sample's `plugin.json` lists `./agents/orchestration` among its agent directories.